**Assembling a Message from streamed events**

A client that parses a Claude Messages API stream begins with a `Message` that has no content yet, delivered by `message_start`. It then builds each content block in turn: the block opens with `content_block_start`, grows through at least one `content_block_delta`, and closes with `content_block_stop`. After the blocks, updates to top-level fields like `stop_reason` come in one or more `message_delta` events. The client knows that the stream has finished when it sees the last event, `message_stop`.